`[]anthropic.MessageParam` is the type of the `Messages` field on `anthropic.MessageNewParams`, the request struct of the Claude API Go SDK. Each element of the slice is a turn of the conversation. A plain-text user turn comes from two nested helpers: `anthropic.NewTextBlock` wraps the string in a text block, and `anthropic.NewUserMessage` wraps that block in a user message.

```go
Messages: []anthropic.MessageParam{
    anthropic.NewUserMessage(anthropic.NewTextBlock("What is the capital of France?")),
},
```